`federation_rule_id` is the single path parameter of the Claude API's List Federation Rule Workspaces endpoint. It is a string holding the ID of the federation rule whose enabled workspaces should be listed, and it sits in the URL between `federation_rules` and `workspaces`:

```
GET /v1/organizations/federation_rules/{federation_rule_id}/workspaces
```

No other path parameter exists for this endpoint.